**Why a Claude API cost total can look 100 times too large**

A cost total read as dollars straight from Anthropic's Admin API overstates spending a hundredfold. Dividing the sum by 100 gives US dollars: 8375.74 becomes $83.7574, the seven-day total in the Claude Cookbook's sample run. The reason is that the `amount` field in `cost_report` (Cost API) results holds minor units. In the Cookbook's Python code, `total_cost_minor_units` accumulates `amount` over every daily bucket before the conversion:

```python
total_cost_usd = total_cost_minor_units / 100
print(f"Total cost: ${total_cost_usd:.4f}")
```